A freelancer builds autonomous helpers for clients who never share a tech stack: a florist on Ruby this month, a parking operator on Go next month. He had planned to hand-write HTTP wrappers for each job.

Anthropic publishes SDKs for Claude Managed Agents (beta) in eight languages, so he can install a package instead:

| Language | Install |
| --- | --- |
| Python | `pip install anthropic` |
| TypeScript | `npm install @anthropic-ai/sdk` |
| Java | `com.anthropic:anthropic-java:3.27.0` in Gradle or Maven |
| Go | `go get github.com/anthropics/anthropic-sdk-go/v2` |
| C# | `dotnet add package Anthropic` |
| Ruby | `bundle add anthropic` |
| PHP | `composer require "anthropic-ai/sdk" "guzzlehttp/guzzle:^7"` |
| Rust | `cargo add anthropic`, then `cargo add tokio --features macros,rt-multi-thread` |

Python, Ruby and Rust share the lowercase name `anthropic`, while C# capitalizes it. The florist's project needs the `bundle add` line, and the parking operator's needs the `go get` path ending in `/v2`.